Fleet reports at a car-rental company have gaps: some mornings the agent's summary of vehicles due for service simply is not there. An on-call engineer wants only the bad attempts, each with its reason.

The summary job is a scheduled deployment in Claude Managed Agents (beta), and each attempt to trigger it leaves a `deployment_run` record. ListDeploymentRuns can filter those records to failures with `has_error=true`:

```
GET /v1/deployment_runs?deployment_id=...&has_error=true
anthropic-beta: managed-agents-2026-04-01
```

Results are paginated, so a long history means reading past the first page. Each failed record carries an `error.type` in place of a `session_id`. Examples are `agent_archived_error`, `environment_archived_error`, `session_rate_limited_error` and `vault_not_found_error`. Those four are examples and not a complete list, so the engineer's tooling should also display values it does not recognize.